The top accuracy measured as of August 2026 on Anthropic's internal agentic-coding benchmark came at $6.21 USD per attempt. That ranking describes the configurations tested up to then. The result rested on five attempts per task, run on August 24 and 25, 2026. It came from two models working together: Claude Opus 5 as executor, carrying out the repository tasks, and a pre-release snapshot of Claude Fable 5.1 as the advisor it consulted.